**Our security admin set an organization rule that keeps Anthropic Human Review off. Will that get in the way when I move a workspace off our storage?**

It will, if the workspace keeps Sealed Safety Data. The detach request for Enterprise Frontier Safeguards (EFS, in beta) sets `safeguards_storage` to type `internal` and `human_review` to type `enabled`. When your organization's policy requires Anthropic Human Review to be off, Anthropic refuses that Claude Admin API request with `workspace_policy_violation`. The same error comes back when the policy requires customer-owned storage.

In both cases the order is the same: have the organization's policy changed first, and then send the detach request.